**Q: Our security lead is leaving and we're about to delete his account. He did most of the attesting on our Security posture page in claude.ai. Will his attestations vanish with him?**

They stay. Deleting the account of the person who attested changes one thing in each attestation: the fields are kept without that person's account. The fields are the structured details of the attestation, such as the control, its value of Completed, Accepted risk, or Failed, and the dates.

His comments, the written answers saved with the attestations, are kept too. Separately, the Activity Feed can hold its own record of who attested, and deleting his account does not remove that record.